Going from an idea to a design no longer requires leaving a Claude conversation, because both steps can now happen in the same one. Anthropic made this possible by building its design product directly into Claude, and it reported the change in a Claude changelog entry dated December 14, 2026. The product that moved inside Claude is called Claude Design.